A moving company's agent turns customers' room-by-room notes into a truck-loading plan. The developer is tempted to pick whichever Claude model has the lowest price per million tokens and be done.

The measure to compare is cost per completed task, which here means the cost of one finished loading plan. Anthropic's advice for agents built with Claude sets an order:

1. Start with Claude Opus 5.6, the suggested beginning for most workloads.
2. Try a lower effort level, or a lower-cost model: Claude Sonnet 5.6 or Claude Haiku 5.5.
3. Compare what each setup costs per completed task.

List prices show the gap per token: Claude Opus 5.6 costs $4 per million input tokens and $20 per million output tokens, while Claude Sonnet 5.6 costs $2 and $10. Running the same set of sample moves through each setup shows which finishes plans for less.